**`scripts/deploy-managed-agent.sh` and the five scheduled agents**

`scripts/deploy-managed-agent.sh` in the Claude for Legal repository deploys the project's scheduled agents as Claude Managed Agents behind your own orchestrator. Export `ANTHROPIC_API_KEY` first, then pass the agent's slug. The five agents are the regulatory feed monitor, renewal watcher, docket watcher, diligence grid and launch radar.

```bash
export ANTHROPIC_API_KEY=sk-ant-...
scripts/deploy-managed-agent.sh reg-monitor
scripts/deploy-managed-agent.sh renewal-watcher
scripts/deploy-managed-agent.sh docket-watcher
scripts/deploy-managed-agent.sh diligence-grid
scripts/deploy-managed-agent.sh launch-radar
```